In the `k12-lesson-plan-creation` skill (GitHub repository anthropics/k12-teacher-skills), a lesson is split into timed phases, and each phase's minutes include the transitions it causes, such as handing out, regrouping and collecting. The pace is one that real students of the grade manage. The phases sum to exactly the stated class period, and the skill's output contract says that transition time "lives inside the phases, never as invisible buffer."